With a limited number of monitoring visits to schedule, a clinical operations manager has to decide where her team's attention should go first. The NIH/FDA clinical trial protocol template in Anthropic's clinical-trial-protocol skill points to risk as the organizing principle for a clinical monitoring plan (CMP), the separate document that details who monitors, how often, at what level of detail, and who gets the reports. In the template's words, a CMP "ordinarily should focus on preventing or mitigating important and likely risks, identified by a risk assessment, to critical data and processes." In practice she would carry out a risk assessment, identify the risks that are both important and likely to affect critical data and processes, and direct the plan toward those. The template also says the type, frequency and extent of monitoring depend on factors considered during that assessment.